**It's mid-month, and our Claude API calls stopped at the $300 limit I set myself. When do they come back, and can I speed that up?**

The error message gives you the timing: the HTTP 400 `invalid_request_error` returned for a self-set spend limit states when access resumes. You don't have to wait until then. Raising the limit or removing it restores access sooner.

To raise an organization's limit, go to Spend limits in the Claude Console (`platform.claude.com/spending/spend-limits`), click **Adjust limit** or **Set limit** next to **Monthly spend limit**, and enter a larger value. It can't go above your usage tier's monthly cap, which is $500 USD on Start.